# Checklist for MCP server maintainers: working with Claude Code

Use this list if you maintain an MCP (Model Context Protocol) server that people connect to Claude Code. The OAuth and handshake items describe the v2 client runtime of Claude Code v2.1.323 or later, outside the compatibility mode that `MCP_SDK_GENERATION=v1` starts.

**Tools**

- [ ] *Every tool intended for Claude is visible to it.* A tool listed only for your server's own interface counts as unavailable in a Claude Code cloud session. Adding `model` to the tool's `_meta.ui.visibility` gives it to Claude. Only you can make this change, since users of your server have nothing to fix on their side.
- [ ] *Full tool names fit within 128 characters.* A longer name is one reason a cloud session shows a count like `3 of 13 tools available`, meaning ten tools cannot be used. Interface-only tools and a deny rule on the user's side can also lower that count, among other causes.

**OAuth sign-in**

- [ ] *The authorization response names the expected issuer.* Claude Code fails the sign-in when the issuer is an unexpected one.
- [ ] *The token endpoint uses HTTPS.* The exceptions are `localhost`, `*.localhost`, `127.0.0.1`, and `::1`. Claude Code will not send credentials to an `http://` endpoint elsewhere, so a server on a local network device with such an endpoint cannot complete sign-in.

**Handshake**

- [ ] *A stdio server survives being asked about protocol revision 2026-07-28.* When a user has left `MCP_PROTOCOL_NEGOTIATION` unset, Claude Code can stop asking a stdio server for 7 days, and a server that exits when asked is one example of what triggers this.